A clinic scheduler reviewing a draft protocol wonders how much slack it allows when a participant cannot come on the planned day. The clinical-trial-protocol skill in Anthropic's anthropics/healthcare repository gives Claude ranges for visit windows, the days allowed on either side of a scheduled visit, in the Schedule of Activities (the procedure-by-visit table, Section 1.3). Screening is ≤28 days and baseline is Day 1. Early visits take ±1-3 days, mid visits ±3-7 days, and late or monthly visits ±7-14 days. Follow-up visits have the widest range, ±14-28 days. An early treatment visit therefore has far less room to move than a follow-up visit. These figures shape a preliminary draft, which the skill says does not constitute official FDA or IRB determination or approval.